**I'm new to this. Can people log in to my web app with their Claude account, and do I have to apply somewhere first?**

They can. The feature is called signing in with Claude, and it launched in beta on December 16, 2026. It lets your users sign up or sign in with their Claude account from your connector, app, or website.

You don't have to request access to get started. Create an app for signing in with Claude in the Claude Console, then test it with up to 10 test users. Once testing is done, publish the app for review. Review therefore comes at the publishing step, after you've created and tried the app.